The skill-creator skill, found in Anthropic's claude-plugins-official repository, lists three stopping conditions for its cycle of revising a skill, rerunning test cases and collecting user reviews. Claude keeps going until the user says they're happy, until the feedback is all empty (which means everything looks good), or until it is not making meaningful progress.